A contractor has finished helping test a podcast-editing web app, and the owner deletes his email address from the tester list to free a slot. The owner assumes that the tokens stored on the server for him stopped working at that moment.

That assumption isn't safe with Sign in with Claude, a Beta Service. The **Test users** list, on the OAuth app's **Settings** tab in the Claude Console, controls who can sign in while the app is in testing. After you remove an address, tokens that your app already holds for that person might work until they expire.

A fresh sign-in is a separate matter: someone who isn't on the list sees a message that the app is in testing. The podcast app therefore shouldn't rely on the list edit to invalidate the contractor's existing tokens.